**Getting `403 Forbidden` from Claude in Microsoft Foundry. What should I check?**

Look at permissions first. A 403 from Claude in Microsoft Foundry can mean that your Azure account lacks the necessary permissions. Access is governed by Azure role-based access control (RBAC), so make sure an appropriate role is assigned to you for the Foundry resource. **Foundry User** and **Cognitive Services User** are two examples of suitable roles. This error differs from `401 Unauthorized`, for which the things to verify are the API key or, with Microsoft Entra ID, whether the access token is valid and unexpired.